A nightly tagging job can eat into committed capacity that an organization would rather save for live users. That happens because Claude Messages API requests use Priority Tier by default once a commitment is in place. To keep the job on standard capacity alone, the Python SDK call below sets `service_tier="standard_only"`. The parameter belongs to the legacy service tiers feature, and Anthropic no longer sells Priority Tier commitments.

```python
client = anthropic.Anthropic()

message = client.messages.create(
    model="claude-opus-4-7",
    max_tokens=1024,
    messages=[{"role": "user", "content": "Tag this product: wool hiking socks"}],
    service_tier="standard_only",
)
```